A weekend load test looks like a harmless way to start a warehouse-robot troubleshooting assistant on Claude Platform on AWS. The company expects discounted terms to be finalized next week, and the developer assumes that the test traffic will be repriced afterward.

It won't be. Discounts can't be applied retroactively to usage incurred before a private offer is accepted, so heavy traffic should wait for acceptance.

A private offer for this platform is accepted in AWS Marketplace. When you sign up on the **Claude Platform on AWS** service page in the AWS Console, the console looks up any private offer associated with your account and prompts you to accept it there. The terms come from your Anthropic account representative. The developer should confirm the terms with that representative, accept the offer in AWS Marketplace, and then run the test.